**On-call runbook: key alerts and missing account events on Claude Platform**

*Signals covered:* organization webhooks (in beta) and the Compliance API Activity Feed.

**Alert: `external_key.failed` received.** This event type was added on November 16, 2026. Anthropic sends it when your key management service keeps refusing a customer-managed encryption key. Open a ticket with the owner of that service and ask why the key is being refused.

**Alert: `external_key.recovered` received.** Added on the same date, it signals that the key works again. Close the matching ticket.

**Report: a member signed out or deleted an account, and the feed shows nothing.** Look at the domain of the member's email address first. Starting November 13, 2026, the Activity Feed recorded activities that belong to a member's account only when the parent organization had verified that domain. Sign-outs, account deletions, and sign-ins by email link or social login are among those activities. On an unverified domain, the gap is expected.

*Remedy:* verify the member's domain so that these activities are recorded for it. Bring in whoever manages SSO before doing so, because verifying a domain can affect SSO. This is a planned change, not a step to take in the middle of a shift.

**Report: SSO sign-ins are missing.** The November 13 change is not the explanation, since SSO sign-ins were recorded as before. Continue investigating.

**Report: an October sign-out by a member on an unverified domain is still visible.** No action is needed. Activities recorded ahead of the change stayed in the feed, so a member's older account events can appear while newer ones do not.